**What does `json_body` do in the `anthropic` crate, and what type comes back when no SDK method covers the route?**

`json_body()` supplies the JSON body for a request that you make with the client's `post()` method. In the Anthropic Rust SDK, which is in beta, this is how you call a Claude API path that has no method of its own:

```rust
let body = json!({ "name": "my-widget" });
let widget: Value = client.post("/v1/widgets").json_body(&body).await?;
```

Here the path is passed as a string, the body is passed by reference, and awaiting the call returns the response as a `Value`, the type annotated on `widget`. The path `/v1/widgets` is only an example, so substitute the endpoint you need. The client also has `get()` and the other HTTP methods for such endpoints.